**I exported a user's Claude Office add-in data on a Mac before wiping it. How can I be sure the copy has everything?**

Compare the copy against the original. On macOS the add-in's stores are SQLite databases, so after running `export-addin-data.sh` from the claude-for-msft-365-install plugin, you can query each one with the `sqlite3` command-line tool. Run this once against the exported file and once against the file still on the Mac:

```bash
sqlite3 <path>/IndexedDB.sqlite3 'SELECT sum(length(value)) FROM Records;'
```

The query adds up the length of every value in the `Records` table. When the two totals match, the copy is whole. Because the check needs the original file, run it before the machine is rebuilt.